**Why couldn't Pacific Community Ventures just send out ordinary surveys for its research?**

It could, but it lost depth by doing so. As the Claude case study describes it, Pacific Community Ventures (PCV), a community lender that researches small business workers and owners, faced a tradeoff. A multiple-choice survey could reach hundreds of clients at once, yet it reduced their answers to checkboxes. One-on-one conversations captured real depth, yet they reached only a handful of people. Chief Data Officer Sachi Shenoy put it this way: "We could send standard surveys out at scale, but you don't get into the real nuance. You don't lift people's voices and their stories in that format." PCV's response was AIKKA, its voice survey tool.